**Checking how much fast mode has cost on a subscription**

A Team or Enterprise member who wants to see their own usage-credits spend in Claude Code, where the organization's credits fund fast mode, runs this command:

```
/usage
```

Someone on Pro, Max, or Ultra pays personally and looks on claude.ai instead. The monthly total there folds fast mode in with other credit spending, so the fast mode share can't be read separately. That total sits under **Settings > Usage**, in the section named **Usage credits**.